Nine Claude models are listed for outputs of up to 300k tokens, in beta, on the Message Batches API with the `output-300k-2026-03-24` header: five Opus versions (5.5, 5, 4.8, 4.7, 4.6), three Sonnet versions (5.5, 5, 4.6) and Claude Haiku 5.5. No Mythos model appears among them. For the verification-gated Claude Mythos 5, the stated output limit is the 128K-token maximum of the synchronous Messages API.